The organizer of a chess club dinner wants artwork for the projector. Half the guests are players and half are partners who have never touched a board, so she worries that an inside reference will be either too loud or alienating.

Anthropic's algorithmic-art skill, instructions for Claude in the anthropics/skills repository, sets a standard for the conceptual reference it has Claude embed in a generative piece. The reference must be so refined that it enhances the work's depth without announcing itself. Someone familiar with the subject should feel it intuitively, while others simply experience a masterful generative composition.

The skill offers a comparison: "Think like a jazz musician quoting another song through algorithmic harmony - only those who know will catch it, but everyone appreciates the generative beauty." It labels this point very important.